Choosing a UI framework for a Linux application on the Zoom Video SDK means picking from four options: Qt, GTK, SDL2 or OpenGL. Qt is the recommended integration, while GTK has the status of supported. The Windows and Mac SDKs use a separate set, namely Win32, WinForms, WPF and Cocoa. These options and ratings are given by `video-sdk/linux`, a skill in the partner-built Zoom plugin in the GitHub repository anthropics/knowledge-work-plugins.